# Why `permissions.allow` entries have no effect in an untrusted workspace

If the `permissions.allow` entries of a workspace don't seem to apply in Claude Code, check whether the workspace is trusted. Trust is the condition for honoring them, and without it Claude Code skips them. It reports the skip as a configuration warning that includes a count of the affected entries: `Ignoring N permissions.allow entries from ... this workspace has not been trusted`. The warning can appear in the CLI, the Desktop app and cloud sessions.